**One of our MCP tools exports about 12 MiB of data. The agent on our self-hosted Claude Managed Agents server says the call failed, but the MCP server's logs show success. What happened?**

The result was too big. A self-hosted Claude Managed Agents server has an 8 MiB limit on MCP tool results, and it refuses anything over that. The model reads an error in place of the result, which is why the agent reports a failure even though your MCP server finished its work.

The model doesn't get a partial result in this case. That differs from custom tools on the same server, where long text is cut without warning. Change the MCP tool so that each result stays within 8 MiB.